**Telling an outdated Stop hook script from the current one**

The phrase `checked out in the project directory` appears in the current commit-and-push Stop hook for Claude Code self-hosted environments and is absent from earlier copies. An operator whose `stop-hook-nudge.sh` lacks that phrase should swap in the current script at every install location and restart the runners afterward. The existing Stop hook settings stay, with one exception: a large checkout calls for a higher `timeout`. Expect one change with submodules, because any prompt about their uncommitted files stops after the swap. Self-hosted environments are a public beta for Team and Enterprise plans.